A check against `Anthropic.APIError` in the Anthropic TypeScript SDK matches three kinds of failure: a connection to the Claude API that failed, an error response with a 4xx or 5xx status, and an aborted request, which throws `APIUserAbortError`. It misses a plain `AnthropicError`. That class is the parent of `APIError` and means that the SDK itself failed, for example by refusing a long non-streaming request.

```typescript
function describe(err: unknown) {
  if (err instanceof Anthropic.APIError) {
    return "connection failure, 4xx/5xx response, or abort";
  }
  return "something else, such as a plain AnthropicError";
}
```